Keeping a Claude Managed Agents (beta) session under a fixed dollar figure, with the cost of any workflow runs counted in, takes one argument at session creation. Convert the figure to cents and write it as a string: $5 becomes `"500"` and $25.00 becomes `"2500"`. That string is the `amount` of `max_list_cost`, nested in a `budget` of type `limit`. With existing `agent` and `env` objects, the Python call is:

```python
session = client.beta.sessions.create(
    agent=agent.id, environment_id=env.id, async_tools={"type": "enabled"},
    budget={"type": "limit", "max_list_cost": {"amount": "500", "currency": "USD"}},  # $5 cap
)
```